A technical writer's site generator runs fine when she launches it herself, yet it fails when Claude Code runs it, right as it first saves its cache to a folder elsewhere on her machine.

She has Claude Code's Bash sandboxing on, which limits where Claude's shell commands can write and connect. A sandboxed command can fail when its program needs a folder or host outside the ones the sandbox allows by default. A host is a website or server. Programs that keep a cache or build output outside the folder where Claude Code was started can fail on their first write there.

She can widen the limits in `~/.claude/settings.json`: `sandbox.filesystem.allowWrite` for folders and `sandbox.network.allowedDomains` for hosts. Allowed folders should stay off `$PATH` and away from shell startup files, and broad hosts such as `github.com` should be avoided.